"Figures computed on" is a line in the Data Note of the `/pre-meeting` template in Anthropic's Claude for Financial Advisors plugin. It gives the dollar total behind the figures and says what that total excludes: any position proxied or left out at the advisor's direction is named along with its value. An account outside the confirmed set does not count as an exclusion and is never named on this line. When nothing was excluded, the line is omitted.